The webinars reference of the Zoom plugin's `meeting-sdk` skill, in Anthropic's knowledge-work-plugins repository, sets out how a Zoom webinar differs from a meeting. Webinar attendees are view-only and have no video, and they raise a hand to unmute, whereas meetings allow attendee video and audio. Q&A and a practice session exist in webinars and are absent from meetings. Registration is described as common for webinars and optional for meetings.